**`NoneType` is not iterable when looping over a group's roles**

*My Python script parses Claude Enterprise group JSON from the Admin API and occasionally crashes on `for rid in group["role_ids"]`. Bug?*

The crash comes from a `null` in `role_ids`, the field that lists the custom roles attached to a group. `null` marks a degraded read: role data was temporarily unavailable when the API answered. A group that has no roles returns `[]`. Handle the two cases separately and fetch the group again when you see `null`:

```python
role_ids = group["role_ids"]
if role_ids is None:
    print("role data unavailable, retry this group")
elif role_ids == []:
    print("no custom roles attached")
```

Avoid `role_ids or []`, which would report a degraded read as a group with no roles.